Yuki looks after developer laptops at a design agency and already controls most tools through environment variables. She has been asked to switch off the Claude Code commands that open pull requests and push fixes to them, and she would like to do it in the style she already uses.

Those commands are `/ship` and `/steward`, and Claude Code has an environment variable for turning them off. Yuki sets `CLAUDE_CODE_DISABLE_SHIP` to `1`. One place to set it for the organization is under `env` in managed settings.

The variable is an alternative to the other method, which sets both `ship-local` (the skill behind `/ship`) and `steward` to `"off"` under `skillOverrides` in managed settings. Since Yuki prefers variables, `CLAUDE_CODE_DISABLE_SHIP` is the route that matches her setup.